Hannah's marketplace app keeps a Go model of its end users for the stable Claude API and a second, differently shaped one for the beta. She also downloads every profile just to find those under enforcement.

Version 2.19.0 of the Anthropic Go SDK (anthropic-sdk-go), released on 2026-12-07, reduced both chores. The beta user profiles resource stopped sending a beta value by default and took on the same fields as the generally available resource, plus `policy_attestations`. It kept the enrollment URL method. The release added `programs`, `enforcement_status` and `enforcement_actions`, along with a filter on enforcement status when listing, which replaces Hannah's client-side sifting. It also added eligibility list methods to list, retrieve and download. The release removed some older beta fields too, so her upgrade needs a review of existing field use.